**Q: We use Gusto. If Gusto reports something blocking payroll, I assume the payroll-prep skill just gives up and I'm on my own?**

It does not give up. With Gusto connected, the payroll-prep skill in Anthropic's small-business plugin tells Claude to call Gusto's payroll-blockers check, `list_payroll_blockers`, before building anything. If blockers come back, each is to be translated into plain English: what it means, who fixes it and where. The skill treats blockers as a routing signal, not a failure. The run still gets built and validated, and what you receive becomes a run sheet with the blocker list attached. A blockers call that errors instead of answering is a different case, and there the skill stops the staging path and offers the spreadsheet route.